**Your first request to Claude Code in the desktop app**

Pick a small codebase you're familiar with, because that is the quickest route to seeing Claude Code's abilities. Then type a plain request into the prompt box, such as `Add tests for the main function`, `Find a TODO comment and fix it`, or `Create a CLAUDE.md with instructions for this codebase`. The conversation with Claude about your code that follows, in the Code tab of the Claude desktop app, is called a session.